Returning from lunch, Dao wants to know how far his repository's security scan has got and what it has used so far.

The full-screen view of the Claude Security plugin for Claude Code, run with `claude-security --tui`, answers both questions. It lists the stages Setup, Inventory, Sweep, Research, Panel and Report, and it highlights the stage that is running. The top of the screen gives the repository, the branch, the sandbox state and the time since the start.

For detail, Dao can read the panels, which cover agents, components, verifier votes, the scan target and the narration, a log of what the scan does. The counts show files and lines read, agents, tokens, leads (places a researcher agent reported) and candidates (possible flaws the verifier agents vote on), as many as fit.